An IT generalist at an architecture firm is checking a colleague's setup. The colleague wants Claude to reach meetings, documents and sketch boards, and he needs to know whether one address serves all three.

Three separate addresses are involved. The troubleshooting guide in the partner-built Zoom plugin for Claude (GitHub repository anthropics/knowledge-work-plugins) lists these MCP server endpoints, each exposing its own tools:

- Zoom MCP: `https://mcp-us.zoom.us/mcp/zoom/streamable`
- Zoom Docs MCP: `https://mcp.zoom.us/mcp/docs/streamable`
- Whiteboard MCP: `https://mcp-us.zoom.us/mcp/whiteboard/streamable`

The Docs endpoint uses the host `mcp.zoom.us`, while the other two use `mcp-us.zoom.us`. The distinction between servers matters because sending a request to the wrong MCP surface is one cause of the error `Can not found tool: ... in this MCP Server` (`-32602`). Running `tools/list` shows the current tool names that a given server exposes.